**Sending a folder tree in one request**

Amara runs sales enablement tooling at a Claude Enterprise company. Her package has nested folders, and she is unsure how to keep the structure intact when uploading it from a script.

Create Plugin in the Claude Plugins API (`POST /v1/organizations/plugins`) takes the files in either of two ways. The first is one multipart part per file, where each part's filename is the file's path within the Plugin:

```
-F 'files[]=@plugin.json;filename=.claude-plugin/plugin.json'
-F 'files[]=@SKILL.md;filename=skills/review-pr/SKILL.md'
```

The second is a single `.zip` or `.plugin` archive that holds all of the files.

Either way, the files must include the manifest, `.claude-plugin/plugin.json`, so Amara confirms that her archive step includes the `.claude-plugin` folder. Claude Console organizations and organizations with HIPAA readiness enabled cannot use this API.